**How to Resume a `/matter-intake` Run When Conflicts Were Not Run**

In the litigation-legal plugin of Anthropic's claude-for-legal repository, the `/matter-intake` skill halts when a new matter's conflicts status is `not-run`. Until that posture is resolved, it creates none of its three outputs: the narrative `matter.md`, the event record `history.md` or the entry in the portfolio log `_log.yaml`. Saying "I'll do it later" does not open the gate. You must choose one of three paths, and your choice is captured in the record.

**Path 1: run conflicts now.** The intake pauses while you clear conflicts as the practice profile (the plugin's `CLAUDE.md` file) describes under Conflicts clearance. Come back with `status: cleared`, or with `status: waived` and a rationale.

**Path 2: mark them pending.** Check the profile first, because this path is allowed only when Conflicts clearance declares parallel intake acceptable. State who is running conflicts, when they are expected back and which entities they are checking. The intake then proceeds.

**Path 3: bypass with a rationale.** You must explicitly acknowledge the bypass. The status stays `not-run`, and an override block is recorded:

```yaml
conflicts:
  status: not-run               # preserved as-is
  override:
    by: [user name]
    date: [YYYY-MM-DD]
    rationale: [why conflicts were bypassed — permanent record; does not auto-expire]
```

Expect to see this override in every `/portfolio-status`, every `/matter` briefing and every `/matter-update`. The skill never removes it. It goes away only when you explicitly edit `_log.yaml` after conflicts are actually cleared.